Removing a Cowork scheduled task from a classic project, the kind of claude.ai project that bundles chats, is something the task's owner can do in claude.ai. The Compliance API gives Claude Enterprise organizations no endpoint for it. Deleting the whole classic project does not help, because those scheduled tasks are not removed by Delete project.